A failed or pending PayPal, Square or Stripe transaction worth more than 200 in the business's currency counts as a risk; the figure comes from `reference/thresholds.md`. An email thread counts as one too if it carries an urgent mark or includes any of four words: "escalation," "complaint," "cancel," or "refund." These are the payment and mail triggers that Claude is told to look for by business-pulse, the business snapshot skill in Anthropic's small-business plugin on GitHub (anthropics/knowledge-work-plugins).